**Do citations depend on how I deliver the search results?**

*We're moving from a retrieval tool to pre-fetched `search_result` blocks in the user message on the Messages API. Will I have to add "please cite your sources" to the prompt now?*

You won't. On models that support search results, such as `claude-opus-5-6`, Claude attaches citations automatically when it uses information from a `search_result` block, whether that block came in a tool result or as top-level user content. The condition is that citations are enabled, since they are disabled by default:

```json
"citations": {"enabled": true}
```

Keep that setting the same on every search result in the request. One caveat concerns the prompt itself: asking for only JSON can leave the response with few or no citations.